A teaching assistant is writing a one-page cheat sheet for students who freeze the first time Claude Code stops and asks whether it may go ahead. He wants to list the exact keys that answer such a question.

Claude Code groups these keys in the `Confirmation` keybinding context, which covers permission and confirmation dialogs. With the defaults, Enter triggers `confirm:yes` and confirms the action, while Escape triggers `confirm:no` and declines it. Up (`confirm:previous`) and Down (`confirm:next`) move between the options, and Space (`confirm:toggle`) toggles a selection.

He prints the action names beside the keys, because a student who prefers other keys needs those names. Running `/keybindings` creates or opens `~/.claude/keybindings.json`, where a block with `"context": "Confirmation"` maps keystrokes to these actions.